**Comparison: listing versus retrieving local sessions in the Compliance API**

Claude Enterprise organizations can read local sessions (conversations on users' machines, with some product coverage in beta) either through the list endpoint or by ID. The two paths return the same session object, but they differ in freshness and in purpose.

| | List | Retrieve by ID |
| --- | --- | --- |
| Path | `GET /v1/compliance/apps/sessions/local` | `GET /v1/compliance/apps/sessions/local/{session_id}` |
| Shape | Objects in `data`, plus `next_page` | One object with no envelope |
| Transcript content | None | None |
| Last activity | `updated_at` is a lower bound | Reflects the exact latest retained call |
| Role in a sync job | Discover active sessions | Confirm current state |

```bash
curl --fail-with-body -sS \
  "https://api.anthropic.com/v1/compliance/apps/sessions/local/clls_01HxKpLmNoPqRsTuVwXyZaBc" \
  -H "x-api-key: $ANTHROPIC_COMPLIANCE_ACCESS_KEY" \
  -H "anthropic-version: 2026-10-21"
```

Discovery works by polling the list with `updated_at.gte`, starting every window a few minutes ahead of the prior run's start time so that consecutive windows overlap. Repeated sessions are collapsed on `id`, their transcripts are fetched again by appending `/messages` to the session path, and repeated messages are collapsed on message `id`.

The messages endpoint shares the exactness of single-session retrieval. That property makes a scheduled reconciliation pass over an older window more thorough than stretching the overlap.

Error handling belongs on the by-ID path. A malformed ID gives 400 Bad Request. A 404 Not Found for the session cannot be read as proof of expiry, because it looks identical whether the session never existed, lies outside the organizations the key can read (another parent organization included), is subject to zero data retention, or has had every call age past retention.